**corporate-legal integration-management: what modes, which flags?**

The post-closing M&A tracker skill in the corporate-legal plugin of Anthropic's anthropics/claude-for-legal repository has five modes, each selected by a flag:

- `--init` (Mode 1) reads the purchase agreement and builds the phased workplan and the consent tracker.
- `--contracts` (Mode 2) imports a contract list, from a repository or an upload, then tiers and classifies it.
- `--report` (Mode 3) generates a status report.
- `--update` (Mode 4) takes a manual update or parses an uploaded status document.
- `--export` (Mode 5) produces a CSV or table export.

The command for the first mode has this form, where the bracketed part optionally names the deal:

```
/corporate-legal:integration-management --init [--deal [code]]
```